**`--field-selector metadata.name=mcp-tunnel-setup` in Argo CD cleanup**

This selector targets the objects that a failed Argo CD setup sync leaves behind in an MCP tunnel install for Claude Enterprise: the setup Job, service account, Role, RoleBinding and network policy. Correct the error in the setup Job's log before deleting anything, because the log is removed with the Job.

```bash
kubectl -n mcp-tunnel logs job/mcp-tunnel-setup
kubectl delete job,sa,role,rolebinding,netpol -n mcp-tunnel \
  --field-selector metadata.name=mcp-tunnel-setup
```

An object that survives the deletion needs its `argocd.argoproj.io/hook-finalizer` finalizer removed, for example through `kubectl edit`. Installs with a different name substitute it for `mcp-tunnel`.